Tokens from Mei's identity provider are not being accepted by her Anthropic organization, and she suspects that the issuer address in the tokens differs slightly from the registered one. She runs the build pipeline and wants to compare the two.

In the Anthropic Terraform provider (public beta), the `anthropic_federation_issuer` data source exposes `issuer_url`, which is the `iss` claim value. The `iss` claim is the field of a JSON Web Token (JWT) that names its issuer, and incoming JWTs must match `issuer_url` exactly.

```hcl
data "anthropic_federation_issuer" "ci" {
  federation_issuer_id = var.federation_issuer_id
}

output "expected_iss" {
  value = data.anthropic_federation_issuer.ci.issuer_url
}
```

Mei should compare her token's `iss` with this output character by character. The separate `name` attribute is an admin-chosen slug identifier for the issuer, and it is not the value that the `iss` claim is matched against.